Managing a storefront that already exists, or adding new mailboxes, is offered to current GoDaddy customers through a plugin in the Claude marketplace. The condition appears in the listing's wording: "If you're already a customer, you can manage an existing storefront or set up new mailboxes." The plugin carrying that description is the one named GoDaddy.